**Skills and memory stores with self-hosted sandboxes**

Skills (which belong to the agent) and memory stores (which belong to the session) are kept by Anthropic even when a Claude Managed Agents session uses a self-hosted sandbox, a beta feature. You do not become their storage location. The environment worker, the process you run to serve the session queue, downloads both at the moment it claims a session. What your sandbox then contains is a copy for that session.